A tag key, in Claude Enterprise project tagging, is a reporting category, and cost code is one example. It is the starting point for the Admin API for project tags, which Anthropic announced in beta on Dec 10, 2026 for eligible Claude Enterprise organizations. An organization owner creates the tag key in claude.ai as the first step, before the organization uses the API to tag projects.